`@anthropic-ai/claude-agent-sdk` is the npm package name of Anthropic's TypeScript Agent SDK, the library whose `query()` function lets TypeScript code interact with Claude Code. One command adds it to a project:

```bash
npm install @anthropic-ai/claude-agent-sdk
```

The package brings a native Claude Code binary for your platform as an optional dependency, so most installs need no separate Claude Code install.